**Q: I've run plenty of content audits. As I understand it, the competitive-brief skill compares topics in one table and formats in another. Do I have that right?**

You do. The content gap methodology in the competitive-brief skill, from the marketing plugin in Anthropic's knowledge-work-plugins repository, uses two tables. The Content Audit Comparison has one row per topic or theme, lists the content that you and each competitor have on it, and ends with a "Gap?" column whose sample entries are "Opportunity for B," "Gap for you" and "Parity." The Content Type Coverage table has one row per format and marks Y or N for each company. Its eight formats are blog posts, case studies, ebooks/whitepapers, webinars, podcast, video content, interactive tools and templates/resources.